**Q: Before I send a request, can I check whether a model lets me skip the thinking it does up front? I'd rather not hardcode a list.**

Yes, the Models API has reported this since October 15, 2026. The setting you mean is `thinking: {type: "between_tools"}`, which turns off up-front thinking. Either of these endpoints tells you whether a model accepts it:

```
GET /v1/models
GET /v1/models/{model_id}
```

Read `capabilities.thinking.types.between_tools` on the model in the response. The list endpoint covers each model it returns, so it suits a startup check across all your candidates. The single-model endpoint is enough when you already know the model ID and want to decide how to build its `thinking` parameter.